Someone posted a bug report in a general engineering channel on Slack, and after twenty replies with Claude helping to diagnose it, a developer named Wen realizes that the broken code is owned by the payments team. Their channel is where the fix should be discussed.

This is the kind of moment that the `!fork` command in Claude Tag, Anthropic's Claude in Slack, is meant for: a discussion that has outgrown its thread. A misplaced bug report is one case. Others are a request that a different team ought to take over and a side question worth a thread of its own.

From inside the original thread, which is in a public channel, Wen sends:

```text
@Claude !fork #payments find the cause of the duplicate charge
```

Claude continues the conversation in a new thread in `#payments`, a public channel that Wen and Claude both belong to.